**Does bedrock-runtime miss out on citations?**

*A colleague told me Claude's citations need Claude Platform on AWS and that our bedrock-runtime integration would have to be migrated first. True?*

Your colleague is mistaken, and citations give you no reason to migrate. Claude's citations feature, which returns the exact document passages that back each claim in a response, works on three AWS offerings: Amazon Bedrock, Amazon Bedrock (bedrock-runtime), and Claude Platform on AWS. All three have the same listing: the feature is stable, and it is available through the Messages API with all models. Whichever AWS route you use, the requirement is the Messages API. Claude Managed Agents does not offer citations.